The launch email in the Claude Code communications kit suggests three first prompts for new Claude Code users to try on the repo they are already in:

- "The test in [file] is flaky — figure out why and fix it"
- "Walk me through how [module] handles [X]"
- "Look at my working diff and tell me what's risky before I push"

The bracketed words are placeholders, to be replaced with a real file, module or behavior from the company's codebase.